**Foundry SDK in the Anthropic Python SDK**

The Foundry SDK was added to the Anthropic Python SDK (anthropics/anthropic-sdk-python) in version 0.74.0, released on 2025-11-18. It was the single feature of that release. Version 0.74.0 fell between 0.73.0 (2025-11-14), which brought the structured outputs beta, and 0.75.0 (2025-11-24), which brought support for Claude Opus 4.5. Python installations at 0.73.0 or earlier do not contain the Foundry SDK.